While tidying a folder of old project exports, an operations analyst named Noah notices that one of Claude's shell commands never ran and that no approval prompt appeared. He works in the Claude tab in **Manual** mode and expected to be asked. One cause fits this symptom in Claude Desktop on 3P with Google Cloud's Agent Platform, version 19.39161.1 or later: in such a session, the inference provider reviews Claude's shell commands and the sub-agents that Claude starts.

If the review flags a command, the command doesn't run, and Claude doesn't ask the user, so Noah gets no prompt to approve. His administrator can't remove the review either, because no Claude Desktop setting turns it off and it applies even where `autoModeEnabled` is `false`.